Halfway through a release thread, Claude tells a backend developer named Oksana that AWS refused its call with 403 and AWS's own error text, and the role turns out to lack permission for that action. She plans to delete the link to AWS and rebuild it so that a new permission takes hold.

Rebuilding is unnecessary. With Claude Tag's federated agent access, Claude exchanges an identity token for the cloud credential, and that exchange already worked. The fix for a missing permission is to grant the IAM permission to whichever identity the connection uses: the AWS role, the Google Cloud service account, or the federated identity when no service account is named. Then she asks Claude to try again. For AWS, the new permission applies without a new sign-in, so Oksana updates the role's policy and requests the retry in the thread.